Someone on a small team building a wedding-seating planner wrote a home-made summary of the Claude API, and they hand it to Claude whenever they ask for help with integration code. Nobody enjoys maintaining it, and nobody is sure it is accurate.

Anthropic publishes a document for exactly this reader. The "API primer for Claude ingestion" is a concise guide to the API that is meant to be ingested, that is, read in, by Claude:

```
https://platform.claude.com/docs/en/claude_api_primer
```

Two things make it fit. It is short by design, and its intended audience is Claude, which is the role the team's summary was trying to fill. The team can give Claude the primer's content in place of their own notes. Claude Platform lists the primer under "Resources for AI ingestion", apart from learning resources such as the Courses and the Claude Cookbook.